The `customize` skill in the privacy-legal plugin of Anthropic's claude-for-legal repository includes sample explanations of downstream effects. When sub-processor notice changes from 30 days to 14 days, the message is: "`/dpa-review` will now flag anything shorter than 14 days as a deviation. Existing DPAs stay as logged." When a new data subject access request (DSAR) exemption is added to the playbook, the message is: "`/dsar-response` will surface this exemption in the assessment step where the facts match." DPA stands for data processing agreement.